**Q: What extra setup or questions come up if I choose Notion or Canva as my output in Anthropic's Small Business plugin?**

Each option needs its own connector. Under the plugin's brand-style skill, Notion output requires the Notion connector, and Claude asks where in your workspace the pages should land. Canva output requires the Canva connector. When Canva is connected, Claude runs `list-brand-kits` and asks once which brand kit to apply, with none as a valid answer. When Canva is not connected, the brand kit question waits, and the first skill that delivers something to Canva asks it.